A café manager has been handed auto-generated graphics with placeholder text still in the headline, and she wants to know whether anything gets checked before it reaches her. The worked example for the social-content-engine skill, in Anthropic's small-business plugin, shows an inspection step for each calendar row that goes through Canva. Claude fires three candidates, or design options, in parallel, exports all three to permanent PNGs and looks at each one.

A faulty candidate is redone alone. In the sample run for Okonkwo Mechanical, candidate 2 of row 1 comes back with its headline in template-default lorem text. That one candidate is regenerated, not the whole row. The three good options are then presented as a single carousel, and the owner, Ray Okonkwo, picks one before work moves to the next row.